**I'd like a "Sources and activity" panel listing everything Claude did server-side during a chat. Is that data exposed in Swift, or do I have to log it myself?**

The transcript already has it. Claude for Foundation Models, the beta Swift package for Apple's Foundation Models framework on OS 27, provides `session.transcript.claudeServerToolActivities`. It lists every server tool call in the conversation (server tools are web search, web fetch and code execution, run on Anthropic's infrastructure), each as a `ClaudeServerToolActivity`. An activity's `content` describes the call. For a web search, that means its `query` and, once they arrive, the search results:

```swift
for activity in session.transcript.claudeServerToolActivities {
  if case .webSearch(let search) = activity.content { print(search.query) }
}
```